The 1Password integration for Claude is a beta feature that Anthropic announced on July 16, 2026. On Mac, it lets Claude use logins stored in 1Password to finish browser tasks that need a sign-in. Claude completes these sign-ins without seeing the password. Anthropic's changelog entry for the feature is titled "Approve 1Password sign-ins for Claude's browser tasks".